**Q: Isn't Claude just the chat app at Claude.ai? My coworker keeps mentioning other "Claudes" and I assumed she meant different websites.**

Claude.ai is one way of working with Claude, but not the only one. It comes as web, desktop and mobile apps, and it is the best fit for general tasks, research, writing, analysis and creating files. Your coworker most likely means the specialized tools that put Claude where people already do their work: Claude Code for software development, Claude Cowork for complex multi-step tasks, Claude Tag in Slack, Claude Design for UI prototypes, Claude for Microsoft 365 in Excel, PowerPoint, Word and Outlook, and Claude in Chrome as a browser sidebar.